To keep stored chats tidy, the Python backend of a chess-coaching app saves only the blocks it recognises from each reply, and it shows the first block to the player. The app reaches its opening database through the Claude API's MCP connector and has just switched to beta `mcp-client-2026-09-15`.

Both habits need to change. That beta pins a remote MCP server's tool list across turns, and assistant messages carry `mcp_tool_listing` blocks. Each assistant message must return to the API unchanged, with those blocks still in place. Code that reads `content[0]` has to skip them.

```python
history.append({"role": "assistant", "content": response.content})
rest = [b for b in response.content if b.type != "mcp_tool_listing"]
```

Filter only for display, never for history. The beta goes on every request and is offered on the Claude API and Claude Models on Google Cloud (Anthropic managed).